A conference organizer has spent weeks talking through plans with Claude in chat, and she now wants to hand off some of the work as tasks. She wonders whether she must introduce herself and her project again in a second place.

She does not. On August 25, 2026, Anthropic announced that the memory Claude uses in chat became the same memory used in Claude Cowork, the product where a user hands Claude a task such as building a budget or a logistics document. Memory here means what Claude keeps about the user between conversations. Because chat and Cowork share one memory, Claude starts from what it already knows about her wherever she works with it. She can turn memory on and control it in Settings > Memory, where everything Claude remembers is shown topic by topic and can be edited or deleted.